A surf-gear shop runs one company-wide authority that signs certificates for its intranet, and an engineer hopes to use it again when letting claude.ai reach the shop's stock server.

An MCP tunnel in Claude Enterprise calls for a certificate authority (CA) that serves the tunnel alone, under both options where you bring your own certificates. The reasons differ.

With "Your own CA", the CA key goes into the deployment. Anyone who can read the namespace's Secrets on Kubernetes, or `data/` on Docker Compose, could then read the company's key, so the company CA stays out.

With "Your own server certificate", the key stays outside, but issuance is the risk. Someone holding one of the tunnel's connect tokens can impersonate the stack's proxy if that person can also obtain a certificate for the tunnel domain from your CA. The engineer creates a new CA dedicated to the tunnel.